Priya runs a university careers office and is showing a student how to get a full analysis of UX researcher roles from Claude. The student has typed a long request and asks, "Where do I switch on the deeper mode? I can't see a button for it."

The feature they want is Research, which the Claude app offers for in-depth analysis. It is enabled from the (+) menu in the chat bar. The student opens that menu, enables Research, and sends the request about the roles and companies she is targeting. Research then searches across her tools and the web and delivers a thorough report with source citations. Priya adds that a quick, specific question, such as one detail about a target company, is a job for Web Search, and that the (+) menu step for Research is for questions needing more depth.